# What the TypeScript Agent SDK puts in the message stream

A call to `query()` in the TypeScript Agent SDK (`@anthropic-ai/claude-agent-sdk`) yields a stream of messages from the Claude Code process that it runs. Two boolean options widen that stream, and both default to `false`.

`includePartialMessages` adds partial message events.

`includeHookEvents` adds lifecycle events for hooks, which are handlers that run on session events. Three message types carry them: `SDKHookStartedMessage`, `SDKHookProgressMessage`, and `SDKHookResponseMessage`.

```typescript
import { query } from "@anthropic-ai/claude-agent-sdk";

for await (const message of query({
  prompt: "Summarize this repository",
  options: {
    includePartialMessages: true,
    includeHookEvents: true,
  },
})) {
  console.log(message);
}
```

Hook reporting is not uniform across events, and two groups depart from the simple on-or-off rule.

The first group is `SessionStart` and `Setup`. Their lifecycle events are always in the stream, so an application that only watches those two hooks can leave `includeHookEvents` unset.

The second group includes `Notification`, `SessionEnd`, `PreCompact`, and `PostCompact`. These events never produce an `SDKHookStartedMessage`, whether or not the option is on. Claude Code still reports on them in narrower cases. It emits an `SDKHookProgressMessage` while a command hook that runs for more than a second produces output. It emits an `SDKHookResponseMessage` only when a hook that runs in the background finishes.

An interface that opens a status row on each started message and closes it on the matching response will therefore have no started message to work from for the second group.